Spending as little as possible while still getting an answer is the aim when timing a Claude API application, so the least expensive run that settles the question is the one to recommend. To let the user see what they are paying for, the run is summarized before it starts: the work to be executed, the request count, an approximate duration, and the base URL and credential variable involved. That one-line summary is the run's plan.